Highly variable gene (HVG) selection in the totalVI CITE-seq reference of the scvi-tools skill, from Anthropic's Bio-Research plugin, applies to the RNA. totalVI uses all proteins regardless of HVG. The reference picks 4000 genes, noting that more are used for CITE-seq, passes `batch_key="batch"` only if that column exists, and subsets the data to the selected genes.

```python
sc.pp.highly_variable_genes(
    adata,
    n_top_genes=4000,  # Use more for CITE-seq
    flavor="seurat_v3",
    batch_key="batch" if "batch" in adata.obs else None,
    layer="counts"
)

adata = adata[:, adata.var["highly_variable"]].copy()
```